For practice at handing off an entire task, Claude Academy has a step that asks the learner to choose a single option and try it out on something real. This step appears in the "claude-for-work" collection (academy.claude.com/collections/claude-for-work), where it carries the name "Hand off a whole task".